After downloading his nonprofit's Claude records, Kwame, the Primary Owner on a Team plan, forwarded a few artifact links to a volunteer who has no Claude account. None of them opened for her.

Artifact links in a Claude organization data export open only for someone signed in with an active Claude account that has access to the artifact. A link also fails if the artifact is no longer available, and links don't open while artifacts are turned off or unavailable for the organization. A link is therefore not a lasting copy. To keep his own copy, Kwame signs in, opens the artifact, and then exports or downloads it, if that option is available.